Seven tools appear on the Claude marketplace listing for a plugin that handles local food ordering in conversation. Three have "menu" in their names: `get-multiple-menus`, `get-single-menu-view` and `get-single-menu`. Two mention a cart, namely `create-cart` and `app_create-cart`. The remaining two refer to restaurants: `discover-nearby-restaurants` and `get-restaurant-ordering-view`. The plugin that lists this set of tools is Order by Cash App.